The menu-costing agents at a restaurant group have stopped doing any work. Their Google Kubernetes Engine (GKE) cluster now reports version 1.37.2-gke.1325000, and the developer on duty is about to start the migration that the team kept postponing.

That is the wrong first action. Self-hosted Claude Managed Agents gives each session a sandbox pod through GKE's Agent Sandbox add-on. GKE 1.37.2-gke.1325000 and later remove the add-on's `v1alpha1` API, and without the move to `v1beta1`, no sandbox starts.

The developer should look for leftover `v1alpha1` in two places: the stored versions of the cluster's Agent Sandbox custom resource definitions, and the `SandboxTemplate` object in each environment's Helm manifest. If either still shows `v1alpha1` on a cluster at this version or later, the path is the procedure to recover the cluster. Don't start with the move to `v1beta1`.